**Briefing: the Pyvar Alm plugin**

Pyvar Alm is a plugin listed on the Claude marketplace at claude.com. It includes exactly one skill, named `pyvar-alm`. According to the listing, that skill runs pyvar's 33 ALM and balance-sheet functions on the live pyvar.com API. ALM is the usual abbreviation for asset-liability management.

The listing's tagline gives the scope in one line: "33 functions: Duration gap, NII/EVE, IRRBB 6 shocks, repricing, NMD, FTP". The skill's description spells several of these items out, and together the two name the following areas:

- **Gap measures:** duration gap and repricing gap.
- **Simulation:** NII (net interest income) and EVE (economic value of equity).
- **Shock scenarios:** the six BCBS IRRBB shocks. BCBS is the Basel Committee on Banking Supervision, and IRRBB stands for interest rate risk in the banking book.
- **Models:** non-maturity deposit (NMD) models and prepayment models.
- **FTP:** funds transfer pricing.

Two numbers in the listing refer to different things. The figure 33 counts the functions that the `pyvar-alm` skill can run, while the figure six counts the IRRBB shocks, which are one of the topics those functions cover.